**Managed profile (Claude Desktop)**

A managed profile is one of three things, depending on the operating system: a macOS configuration profile, a Windows registry policy, or the file `/etc/claude-desktop/managed-settings.json` on Linux. When the profile sets any key other than app-behavior keys, Claude Desktop on that device uses the profile's configuration. It keeps doing so until the device's user moves it to the Enterprise Admin Console. Admins can prevent that move, or allow it only for their own organization.